**My MCP server has a certificate from a well-known public CA. Surely the tunnel's `mcp-proxy` trusts that automatically?**

It doesn't by default. In the Claude Enterprise MCP tunnel stack, `upstream.tls.include_system_cas` defaults to `false`. Set it to `true`, and for `https://` routes the proxy trusts public CAs, along with any CA that you added to the image:

```yaml
upstream:
  tls:
    include_system_cas: true
```

Every `https://` route needs either this setting or `upstream.tls.ca_file`, which points to a CA bundle that you mount in the proxy's container. On Helm, put these lines under `gateway.config` in `values.yaml`. On Docker Compose, they belong in `config/mcp-proxy.yaml`. Merge them into an existing `upstream` key if you have one.